**Q: Claude Platform on AWS. Going through Enterprise Frontier Safeguards setup and I see no internal/customer option anywhere. Did I skip a screen?**

You didn't miss anything. On Claude Platform on AWS, the Verification Portal has no question about how your organization is used during setup for Enterprise Frontier Safeguards (EFS), which is in beta. The same is true on Claude Models on Google Cloud (Anthropic managed).

On these two platforms, someone at Anthropic sets the value for you. Ask your account team, or contact support, to set the organization to internal use or customer use. After that, continue with what you need: the EFS setup guide for your platform, or only the data retention exemption, which an eligible organization gets once it's set to internal use.